Flask and FastAPI are two example choices for building the API wrapper of a Claude support chatbot. Either one can wrap the chatbot's Python code into an HTTP service. Such a service could accept the user's input and return the Assistant response in its entirety. They are examples only, and the wrapper itself is meant to be simple.